**Seven fields, one lookup file**

Seven account fields are available to an ERP rule on Tres Finance: `inventory_account`, `income_account`, `expense_account`, `fee_account`, `gain_account`, `loss_account` and `unrealized_gain_loss_account`. To fill one, the rule refers to an account by UUID. Each entry in `chart_of_accounts.txt` is written as the account name followed by a value in parentheses, and that parenthesized value is the UUID to use:

```
"<name>" (<value>)
```

This method is specified in tres-erp-rule-suggestions, a TRES Finance plugin skill.